**Q: I've been waiting for my Managed Agents session to reach `terminated` so I know the task succeeded, and it never gets there. What am I missing?**

You're watching for the wrong status. When a Claude Managed Agents session (beta, header `managed-agents-2026-04-01`) completes its work, it moves to `idle`. Successful completion does not produce `terminated`.

Two things lead to `terminated`: the session hit an unrecoverable error, or it was archived. If you see that status on a session that nobody archived, suspect a failure. Transient errors look different, since they put the session in `rescheduling` while it retries automatically.

One caution when you switch to watching for `idle`: a session can also be `idle` while a workflow run is still open, so that status alone doesn't confirm that everything has finished.